A developer who wants to write the Claude API prompt cache ahead of traffic sends a zero-output request, one with `max_tokens: 0`. Such a request works as a direct call, but bundling it with others for batch submission ends in an `invalid_request_error`. The restriction concerns Message Batches: a `max_tokens` of zero inside a Message Batches request is rejected, so cache warm-ups cannot travel by that route.